**No implicit `us-east-1` for Claude on Bedrock in Python SDK 1.x**

Deployments that never configured an AWS region used to get `us-east-1` with a warning. After upgrading to `anthropic` 1.x they get a `ValueError` unless the boto3 session or profile, the `AWS_REGION` / `AWS_DEFAULT_REGION` variables, or an `aws_region=` argument supplies one. Check env files, Dockerfiles and deployment manifests instead of guessing a region. Streaming changes too: unknown event types are skipped, the only known case being the `amazon-bedrock-invocationMetrics` frame. Filters for that frame can be deleted, while its consumers no longer receive it. The region rule applies to both `AnthropicBedrock()` and `AsyncAnthropicBedrock()`.